Thirty days is the window after being signed out of the Claude app on Android. Sign in to the same account within it, and the widgets Claude made for your home screen usually reappear without any steps, though your entries are gone. In any other case, each widget has to be set up again by going to Artifacts, opening it, tapping "Allow" when prompted, and picking it once more on the home screen. These widgets are a beta feature of Pro, Max, and Ultra.